**Onboarding note: the same JSON outputs request on a laptop and in CI**

Welcome to the team. Our smoke test sends one raw HTTP request to the Claude API using JSON outputs, the feature that makes Claude's response follow a schema. You can run it locally once you have signed in with the `ant` CLI:

```bash
curl https://api.anthropic.com/v1/messages \
  -H "content-type: application/json" \
  -H "Authorization: Bearer $(ant auth print-credentials --access-token)" \
  -H "anthropic-version: 2026-10-21" \
  -d '{
    "model": "claude-opus-5-6",
    "max_tokens": 1024,
    "messages": [{"role": "user", "content": "Extract the key information from this email: John Smith (john@example.com) is interested in our Enterprise plan and wants to schedule a demo for next Tuesday at 2pm."}],
    "output_config": {"format": {"type": "json_schema", "schema": {
      "type": "object",
      "properties": {
        "name": {"type": "string"},
        "email": {"type": "string"},
        "plan_interest": {"type": "string"},
        "demo_requested": {"type": "boolean"}
      },
      "required": ["name", "email", "plan_interest", "demo_requested"],
      "additionalProperties": false
    }}}
  }'
```

The credential depends on who is calling. On your laptop, the `Authorization` header sends the access token from your CLI sign-in, which `ant auth print-credentials --access-token` supplies. A workload such as our CI job uses a token from Workload Identity Federation instead. Anyone holding a Developer API key can send the key in place of the token.

In the body, `output_config.format` holds two things: `type: "json_schema"` and the `schema`. This schema declares three strings and one boolean, lists all four in `required`, and sets `additionalProperties` to `false`.

Look for the answer in the response's text content block. For this email, `claude-opus-5-6` returns JSON like this:

```json
{"name": "John Smith", "email": "john@example.com", "plan_interest": "Enterprise", "demo_requested": true}
```

Writing the field by hand suits a shell test. In application code, SDK helpers set `output_config.format` for you and parse the response into your own type.